The browser and computer use SDK toolsets are classes found in Anthropic's Python and TypeScript SDKs. Their job is to connect a Claude tool to an environment that you supply. For the browser use tool, which lets Claude navigate, read and interact with webpages, that environment is a browser. For the computer use tool, which provides screenshot, mouse and keyboard control, it is a desktop.